# A host restart during an open SSH session

Suppose an SSH host restarts while Claude is in the middle of a turn and the user's Claude Desktop is still open. The Claude Code engine on the host ends, but the work can pick up again, because the app can start a new engine and have Claude continue. Two limits cap this: three continues or 24 hours. No search is made beforehand for commands that the old engine left running. This app-stays-open behavior in SSH remote sessions needs Claude Desktop 2.42304.0 or later.